**What does vidiq-mcp-specialist do in the vidIQ plugin for Claude?**

Its role has three parts. First, vidiq-mcp-specialist researches creator opportunities and channel performance with vidIQ MCP. Second, it routes requests to the right workflow. Third, it handles media jobs and authorized account changes. The word "authorized" is a condition on that last part: the account changes it handles are authorized ones. Among the seven components listed for the vidIQ plugin in the Claude plugin marketplace, it is the one described as combining research, request routing, media jobs and account changes, whereas components such as vidiq-channel-audit and vidiq-new-upload-review each cover a particular kind of analysis.